Customers of a custom greeting card printer upload a photo and type a message, and orders now arrive from around the world. The developer runs each message through a translation step before an English-only filter, while nobody compares the words with the photo.

Claude can take over both parts of this content moderation job. Its multilingual capabilities let it classify content in various languages without separate models or extensive translation processes, which traditional machine learning approaches typically require for each supported language. That streamlines moderation for a global customer base. Its multimodal capabilities let it analyze and interpret both text and images, which suits settings where different media types need to be evaluated together. The developer defines the unsafe categories once and gives Claude each card's message in its original language along with the uploaded photo, so that the card is assessed as a whole.